Nonprofits operating at scale may want custom data retention controls, System for Cross-domain Identity Management (SCIM), or observability and monitoring through the Compliance API. Anthropic lists these features under the Enterprise plan of Claude for Nonprofits. That plan also brings an enhanced context window and more usage than the Team plan, subject to usage limits, while keeping every feature that the Team plan has.